An event-ticketing assistant asks for approval before issuing a refund. While that approval is pending, the operator types a follow-up, and the request fails with a 400.

Claude Managed Agents sessions normally queue messages, with two exceptions in which only settle events are accepted.

The first is a session waiting on the client, signalled by `stop_reason: requires_action`. A `user.message` sent then returns a 400 unless the session has async tools. The ticketing app resolves the pending call first: `user.tool_confirmation` answers a call whose `evaluated_permission` is `ask`, and `user.custom_tool_result` answers a custom tool's call. The app holds the operator's follow-up until then.

The second is a session paused at its budget, marked `budget_reached`. Another message does not restart it. Changing the budget or removing it resumes the session.